Earlier-request thinking is the reasoning that Claude wrote during previous requests of an assistant turn that is still open. On the Claude API, a tool loop counts as a single assistant turn, no matter how many requests it needs, and the turn closes only with Claude's full response. Until then, that reasoning remains in the context and each following request pays for it as input. Every model that supports thinking handles it this way, so a loop on Claude Opus 5.5 and a loop on Claude Haiku 5.5 follow the same rule.